**I'm wiring up Claude Managed Agents and I've got my model choice, a system prompt, some tools and a couple of MCP servers ready. Where does all of that go, and what should I hang on to from the response?**

All of it goes on the agent, the persisted config that sessions later reference. In Managed Agents (beta), `model`, `system`, `tools`, `mcp_servers` and `skills` are agent fields, and you set them with `POST /v1/agents`, which the SDKs expose as `agents.create()`.

Keep two values from the response: `agent.id` and `agent.version`. The ID is what each later `POST /v1/sessions` call uses to refer to the agent. The version matters because agents are versioned, and a session can pin an exact version with `{type: "agent", id, version}`. Saving only the ID leaves you without a record of the version you created.